**Software development lifecycle (SDLC)**

The software development lifecycle, abbreviated SDLC, is the process that takes software from idea to production. Claude Academy's AI-native SDLC playbook describes most organizations as running some version of the same six stages: planning, design, building, testing, deploying and maintaining software. The playbook groups its own content under matching stage names, which are Plan, Design, Build, Test, Deploy and Maintain.